Adding many new leads to an Apollo.io outreach sequence that already exists involves finding people who fit the targeting criteria, enriching them, creating contact records without duplicates, and enrolling them in bulk. The Apollo plugin for Claude Code and Cowork covers these steps in one skill, which shows a preview of candidates before enrolling anyone and a full summary at the end. That skill is `/apollo:sequence-load`.